Identifying the object that a Claude Enterprise audit event affected takes two values: its kind, stored in `type` as an `AuditEntityType`, and its UUID, stored in `uuid` as a string. Two further values may be None, namely the string `name` and the dictionary `metadata`, because they appear only when available. Together these four fields form the entity info, found in the `entity_info` column when an entity is relevant to the event.